**The code execution container: runtime and resources**

The container behind the Claude API code execution tool is a secure sandbox designed for running code, with a higher focus on Python. Its specifications are:

- **Operating system:** Linux-based
- **Architecture:** x86_64 (AMD64)
- **Python version:** 3.11
- **Memory:** 5 GiB of RAM
- **Disk space:** 5 GiB of workspace storage
- **CPU:** 1 CPU

Bash commands and file operations that Claude performs through the tool run in this environment.